**I need to do maintenance on our AI security server. What's the cleanest way to pause Inference hooks?**

Switch **Enforce verdicts** off on the Inference hooks settings page in your Claude Enterprise organization. Within about a minute, every check stops and nothing further is sent to your AI security server. Requests that are already in flight finish under the old setting, so traffic doesn't end at the instant you flip the switch.

This option suits maintenance because the settings page remains available while enforcement is paused. When the work is done, turn **Enforce verdicts** on again yourself, since automatic recovery applies only to circuit breaker trips and won't undo a manual pause.